**Chatty question from a newcomer: my tutoring bot resends the whole conversation each turn. If I want manual control over caching, which bits do I tag?**

Tag two blocks with `cache_control`, which Claude's prompt caching calls explicit breakpoints: the long system prompt's text block and the last text block of the newest user message. Earlier turns get no marker. In the Python SDK:

```python
client = anthropic.Anthropic()

response = client.messages.create(
    model="claude-opus-5-6",
    max_tokens=1024,
    system=[{"type": "text", "text": "...long system prompt",
             "cache_control": {"type": "ephemeral"}}],
    messages=[
        {"role": "user", "content": [{"type": "text",
            "text": "Hello, can you tell me more about the solar system?"}]},
        {"role": "assistant", "content": "Certainly! It consists of eight planets..."},
        {"role": "user", "content": [
            {"type": "text", "text": "Good to know."},
            {"type": "text", "text": "Tell me more about Mars.",
             "cache_control": {"type": "ephemeral"}},
        ]},
    ],
)
```

Blocks marked on earlier turns are still read from the cache by a request within 5 minutes.